**Which metrics capture "got it right the first time" for a Claude-based ticket router? I've heard that 100 percent is the only acceptable bar.**

Two metrics cover it from opposite sides, and neither benchmark asks for perfection.

Routing accuracy is the share of all tickets that reach the appropriate team or individual on the first try. Industry benchmarks often aim for 90–95 percent, although the figure can shift with how complex your support structure is.

Rerouting rate counts how often a ticket has to be reassigned after its initial routing, and a lower number suggests better first placement. Aim to stay below 10 percent. Top-performing systems get down to 5 percent or less.